**An MCP proposal with no wire changes and no reference implementation**

A developer looking for protocol code that implements the Model Context Protocol (MCP) extension stages (Experimental, Beta and Stable) will find none. The stages are a matter of process, so every message exchanged on the wire stays as it was. Reaching Final status delivers two kinds of output: updated documentation and extension specifications relocated into directories named for their stage. The proposal that works this way is SEP-3392, Extension Lifecycle, a Final Process SEP created 2026-09-25.